A desktop support technician manages four different laptop models, and most run Windows. Before the company adopts Claude Desktop on 3P (Claude Desktop connected to its own third-party cloud provider), she wants to know which machines can run Cowork, rather than learning from help desk tickets.

The tool for this is the Cowork readiness check, which should be run on each hardware model. Cowork needs hardware virtualization on the device. Windows adds two more requirements:

- The Virtual Machine Platform feature
- The `.msix` package of the app, which Cowork requires

Installing the `.msix` package needs administrator rights. The app should be packaged and its automated deployment tested with the team that manages devices, and the schedule should allow time for that work.